A code reviewer at a wedding-planning startup stops on one line. The author wanted each seating-chart run limited to five dollars and typed `Amount = "5"`. That value is a hundred times too small. In Claude Managed Agents, a session budget's `MaxListCost` holds an `Amount` that is a string counted in cents, so five dollars is written "500". By the same rule, "2500" with `Currency = "USD"` stands for $25.00.

The corrected property for the C# SDK's beta method `client.Beta.Sessions.Create` looks like this:

```csharp
Budget = new() { MaxListCost = new() { Amount = "500", Currency = "USD" } },
```

The quotation marks matter, since the amount is passed as text. The unit deserves a check before the code ships, and so does the placement: a budget must be part of the creation call, because a session that exists without one cannot be given one later.